A partial block in Claude Tag is a block entry that lists only some `methods` or `path_patterns` for a host, and it has two drawbacks. It is less dependable, because the service might expose the same action through a different method or path. It can also make some tools fail, because Agent Proxy decrypts requests to the rest of the host, as it does for an allow entry. Block the whole host when you can, as this entry for the beta Claude Tag API (Claude Enterprise only) does by default:

```json
{"match": {"hosts": ["example.com"]}, "action": {"type": "block"}}
```